At a logistics company on Claude Enterprise, an employee attached an outdated route sheet to a chat, and Claude went on working with it in a session in the cloud. An internal tools developer removes the upload by its file ID and wonders whether any copy is left.

One can be. The Compliance API's Delete file endpoint does not reach a copy of the file held in a chat's cloud session. The way to remove that copy is to delete the chat, which deletes the sessions that were started for it:

```bash
curl --fail-with-body -sS -X DELETE \
  "https://api.anthropic.com/v1/compliance/apps/chats/claude_chat_01H5CWunD7RpVJ5bHa8RCkja" \
  -H "x-api-key: $ANTHROPIC_COMPLIANCE_ACCESS_KEY" \
  -H "anthropic-version: 2026-10-21"
```

The chat delete goes only one level deep. If one of those sessions started further sessions of its own, they are not deleted. The call is permanent and needs a Compliance Access Key with the `delete:compliance_user_data` scope.